Getting Claude API features while paying through AWS Marketplace is the need that leads a Claude Code deployment to Claude Platform on AWS. It is a separate option from Amazon Bedrock, which bills pay-as-you-go through AWS and targets AWS-native deployments; here the pay-as-you-go charges go through AWS Marketplace. The two options share much else: multiple AWS regions, authentication by AWS credentials or API key, cost tracking in AWS Cost Explorer, CloudTrail and IAM policies.